A student writing a small Model Context Protocol (MCP) client by hand announces which protocol version it speaks on the first HTTP call only. He assumes the server will remember it for the calls that follow.

That assumption does not hold on the Streamable HTTP transport at revision 2026-07-28, which also removed protocol-level sessions. Every POST to the MCP endpoint, the single URL that the server exposes, MUST include an `MCP-Protocol-Version` header. The rule applies to the hundredth request as much as to the first.

The fix is to set the header in the one function that builds all outgoing POSTs:

```http
MCP-Protocol-Version: 2026-07-28
```

The value has to equal the `io.modelcontextprotocol/protocolVersion` field in that request body's `_meta`, so he fills both from the same variable.